**File checkpoints belong to one session (Claude Agent SDK)**

A file checkpoint in the Claude Agent SDK is a restore point for files on disk: each prompt that starts a turn is a checkpoint, identified by the UUID of its user message. Checkpoints are tied to the session that created them. For this reason, an application that wants to rewind later, with `rewind_files()` in Python or `rewindFiles()` in TypeScript, captures the session ID along with the checkpoint UUID and resumes that same session.